On Friday afternoon, a warehouse planner left a consent prompt open. Mei, the platform administrator, changed the agent's inventory server entry over the weekend. When the planner finished the consent on Monday, the tool call came back as an error instead of stock numbers.

In Claude Managed Agents on Amazon Bedrock (beta header `managed-agents-2026-04-01`), such a prompt is an `agent.mcp_elicitation` event, sent when an MCP server needs a person to act. An `accept` answer in a `user.mcp_elicitation_response` normally makes the service call the tool again with the same input. The exception applies here. If the tool has by then been removed or disabled, or the `mcp_servers` entry of that name has changed, the service skips the call and the tool call ends with an error result. Mei's edit to the entry explains what the planner saw.